# Two Companies, One Goal: Reaching the Data Retention Exemption

Consider two companies that Anthropic approved through the application for Enterprise Frontier Safeguards (EFS, in beta). Each has an organization with Legacy zero data retention (Legacy ZDR), used only by employees, with HIPAA readiness off. Each wants just the data retention exemption, which allows such an organization to use supported Covered Models, the models that require data retention, under Legacy ZDR.

The first company is on Claude Platform. Its administrator states how each organization is used in the prompts of the Verification Portal, Anthropic's site for applying to programs, and marks this one **Internal use**. Care is needed here, since the company couldn't undo a **Customer use** selection itself. At the terms, the question is what the company needs. EFS or Enterprise Data Controls would require accepting, which it also couldn't undo itself. The exemption goes to eligible **Internal use** organizations either way, so the administrator finishes without the terms, and the organization gets the exemption.

The second company is on Claude Models on Google Cloud (Anthropic managed). Its portal has no question about use, so the administrator asks the account team, or support, to set the organization to internal use. When an eligible organization has that setting, it gets the exemption. Claude Platform on AWS works the same way.

Both companies verify alike. Each sends a request to a supported Covered Model from a Legacy ZDR workspace in its internal use organization. If the request succeeds, the exemption is working. If it returns a data retention error, either the exemption is absent or the model isn't one that the exemption supports, because both cases fail identically.